Months after a robotics company verified `example.com`, its test engineers are still missing from a chart of device enrollments. Their addresses end in `lab.example.com`. The developer plans to fix this, then rerun the chart for the past quarter.

Only half of the plan works. The Activity Feed of Claude's Compliance API records account-level activities, such as `trusted_device_enrolled` and `user_logged_out`, for members on domains the parent organization has verified, and it treats each subdomain separately. Just as `example.com` does not cover `eu.example.com`, it does not cover `lab.example.com`, which needs its own verification. Recording for the test engineers starts at that verification, and the feed does not backfill what came earlier, so the past quarter stays incomplete. If the parent organization requires SSO, the newly verified subdomain will require it too, for the same products.